A logistics company prototyped its dispatch assistant in Python and now has Go, Java and C# teams porting it. One engineer searches the ordinary messages client for the helper that automatically executes tools until Claude finishes, and finds nothing.

That helper is the tool runner, which replaces a hand-written loop of calling the Claude API, running tools and returning results. It sits in the beta messages namespace, and each SDK spells it its own way:

- Python: `client.beta.messages.tool_runner()`
- TypeScript: `client.beta.messages.toolRunner()`
- Java: `client.beta().messages().toolRunner()`
- PHP: `$client->beta->messages->toolRunner()`
- C#: `client.Beta.Messages.ToolRunner()`
- Go: `client.Beta.Messages.NewToolRunner()`

Go's name carries a `New` prefix, and Java reaches the namespace through method calls. The usage idea is shared: define tools as functions, give the runner the list, and retrieve the final message after the loop completes.